A QA manager wanted testers' Claude Code sessions kept off the staging tool server, so he blocked `https://staging.example.com/*`. One tester still connected, to `https://staging.example.com:8443/api`.

Entries in Claude Code's `deniedMcpServers` list, which blocks matching MCP servers, handle ports exactly as allowlist entries do. With the hostname written in full and no port, his pattern blocked port 443 alone, leaving 8443 open. He has two wider choices. `https://staging.example.com:*/*` blocks `https` servers on that host on every port. `*://staging.example.com:*/*` goes further and blocks the host whatever the scheme and whatever the port. Wanting staging fully off limits, he used the broadest one:

```json
{
  "deniedMcpServers": [
    { "serverUrl": "*://staging.example.com:*/*" }
  ]
}
```